A developer at a physical-therapy scheduling company sets a transcript pull to run every other month and expects it to include Word and browser conversations from staff computers. The company's Claude Enterprise organization has HIPAA readiness enabled, which breaks both assumptions.

With HIPAA readiness enabled, the Compliance API local session endpoints, `/v1/compliance/apps/sessions/local`, return Cowork and Claude Code sessions only. Local sessions from other products, including Claude for Microsoft 365 and Claude in Chrome, are not returned. The job should expect the `product_surface` values `cowork` and `claude_code`.

Captured session content in such an organization is stored for 30 days. A gap of two months between runs outlasts that period, so the pull needs to run at intervals shorter than 30 days.